The engineering manager of a warehouse-scheduling product is drawing up a rollout plan. The product calls Claude through Claude Models on Google Cloud (Anthropic managed), and the company is approved to pass Anthropic's safeguards on to its logistics customers. She wants to know which tickets go at the top of the plan and who owns them.

Offering Enterprise Frontier Safeguards (EFS) to customers begins with two steps on this platform, and the same two on Claude Platform on AWS:

1. An admin accepts the terms. The admin opens the Console's Grants or Programs page, clicks **Open Verification Portal**, and follows the instructions for the platform in use.
2. The company contacts its Anthropic account team and asks for the remaining setup steps.

The first ticket therefore belongs to an admin. Work on the remaining steps waits until the account team confirms that the organization can offer EFS to its customers.